An independent market researcher has three versions of one trading idea. He wants to know under which conditions the idea earns its results, which version is better, and how it behaves across several assets drawing on one pool of money. The TextToQuant plugin for Claude covers each question. To show where the edge lives, it breaks down performance by market regime and by indicator context. For the choice between versions, it compares strategy variants side by side. For the last question, it builds shared-capital multi-asset portfolios, in which several assets share the same capital. All of this is available from Claude, on strategies that TextToQuant has parsed from plain English and backtested on real market data.